A game studio's narrative engine uses Claude to voice characters, and its monitoring code throws an exception on any report value outside a fixed list. The developer wonders whether that strictness is safe.

It is a poor fit for `input_transformations`, the Messages API response array that reports replayed `thinking` blocks failing preserved-thinking checks on models such as Claude Haiku 5.5 (beta header `thinking-binding-controls-2026-08-01`). Later checks add new values, so code should ignore entries whose `type` or `reason` it does not recognize. In Python, on a parsed JSON body:

```python
TYPES = {"thinking_dropped", "thinking_mismatch_allowed"}
REASONS = {"prefix_binding_mismatch", "model_binding_mismatch",
           "organization_binding_mismatch"}

known = [e for e in body.get("input_transformations", [])
         if e.get("type") in TYPES and e.get("reason") in REASONS]
```

An unfamiliar entry is skipped here and the game keeps running.